`linear_graphql` is an example custom tool for Claude Managed Agents that keeps an API key on the host. Its declaration in the agent's `tools` holds no credentials. When an allowed `agent.custom_tool_use` event with that name arrives, the orchestrator (the process reading the SSE stream) makes the request with the host's key. In TypeScript:

```ts
// Agent template
tools: [{ type: 'custom', name: 'linear_graphql', input_schema: { /* query, vars */ } }]

// Orchestrator
const result = await linear.request(event.input.query, event.input.vars)
```

The `gh` CLI, local eval scripts and anything else needing host-side auth or binaries can use this shape.